# Troubleshooting: a slash command in Claude Code won't appear or won't run

**Symptom: `Enter` reports "Unknown command", although similar commands were listed.**
The likely cause is a typo in the command name. After a typo, Claude Code highlights nothing in the `/` menu. The close matches remain visible, but none is selected, so `Enter` submits your text exactly as typed. Choose the intended command with `Tab` or the arrow keys, or correct the spelling.

**Symptom: the menu shows `No commands match "/name"`.**
Claude Code displays this message when nothing in the menu matches your input. Two causes are worth checking beyond spelling.

1. *The command isn't available to you.* Claude Code leaves most unavailable commands out of the menu. For example, `/whiteboard` doesn't appear when your organization has the Whiteboards template turned off.
2. *The command is hidden and you typed only part of its name.* A few available commands, `/heapdump` among them, are kept out of the menu by design. A partial name never reveals one. If the fragment matches no visible command either, you get the same no-match message even though the hidden command is available. Finish typing the whole name.

**Symptom: a correctly spelled command is rejected.**
Submitting a command that is unavailable to you produces one of two results: "Unknown command", or a message explaining why the command is unavailable. The text "Unknown command" therefore doesn't prove a spelling mistake. If the name is right, check the command's requirements, which can include a plan, a sign-in method, a minimum Claude Code version, or an organization setting.